**First week with the Claude API. I saw both `stop_reason` and `stop_sequence` in a response, plus `stop_sequences` in an example request. How do these three relate?**

`stop_sequences` is a request parameter: a list of custom strings at which Claude stops generating. `stop_reason` is the response field that says why generation ended, and the value `"stop_sequence"` means one of your strings was hit. The response field `stop_sequence` then tells you which string fired. This Python SDK example uses all three:

```python
client = anthropic.Anthropic()
response = client.messages.create(
    model="claude-opus-5-6",
    max_tokens=1024,
    stop_sequences=["END", "STOP"],
    messages=[{"role": "user", "content": "Generate text until you say END"}],
)

if response.stop_reason == "stop_sequence":
    print(f"Stopped at sequence: {response.stop_sequence}")
```

Note the plural name on the request side and the singular name on the response side.